**My JSON parser throws errors on tool arguments ever since I turned on streaming with the Claude Messages API. I expected each event to hold a complete input object, like the non-streamed `tool_use` block does. What am I missing?**

The streamed pieces are fragments of a JSON string. For a `tool_use` content block (Claude's request to call a tool), each `content_block_delta` event has a delta of type `input_json_delta`, with the fragment in `partial_json`:

```json
{"type": "content_block_delta","index": 1,"delta": {"type": "input_json_delta","partial_json": "{\"location\": \"San Fra"}}
```

This fragment breaks off inside the value and has no closing quote or brace, so it can't be parsed alone. Join the block's `partial_json` strings in order, and parse the result once `content_block_stop` marks the end of that block.